**Second attempt at moving our Docker Compose MCP tunnel (Claude Enterprise) to a new connect token. Where in the procedure do I pick up?**

Go back to the beginning, the **Store the new token** step, once you've removed the failed second tunnel client and corrected whatever made it fail. That step writes the new token to `data/connect-token` in the deployment directory, and the second tunnel client reads it when it starts. The order is especially important if you restored the old token during recovery, since the file would otherwise still hold it.

Check that your secrets manager has the old token before the file is overwritten. Then start the second client, run the command that stops the old one, and look for `relay authenticated`. Run all the steps in one shell.